Daniel, a front-end developer at a property management firm, is laying out a table of the credentials stored in the firm's Claude API vault and has to decide on columns before he sees real data.

Anthropic's example response for the beta List Credentials endpoint, `GET /v1/vaults/{vault_id}/credentials`, shows a vault credential object with these fields:

```json
{
  "id": "vcrd_011CZkZEMt8gZan2iYPQfSkw",
  "archived_at": null,
  "auth": {
    "mcp_server_url": "https://example-server.modelcontextprotocol.io/sse",
    "type": "static_bearer"
  },
  "created_at": "2026-03-15T10:00:00Z",
  "metadata": {
    "environment": "production"
  },
  "type": "vault_credential",
  "updated_at": "2026-03-15T10:00:00Z",
  "vault_id": "vlt_011CZkZDLs7fYzm1hXNPeRjv",
  "display_name": "Example credential"
}
```

From this, Daniel can use `display_name` as the row label and `id` as the row key, show `created_at` and `updated_at` as dates, and render `metadata` as tags. The `vault_id` names the vault, `type` is `"vault_credential"`, and `auth` is a nested object. His code must accept null for `archived_at`, since the example has that value.